**Plugins API pins set before November 8, 2026**

A pin is the fixed version choice on an organization-owned Claude Enterprise plugin, shown as `served_version_pinned: true`. Any pin made through the Plugins API before November 8, 2026, should be treated as if it had been set in claude.ai. The difference matters because, under a claude.ai pin, a version an administrator saves in claude.ai might become served without being chosen. To replace such an older pin, use the API to set the version you want served:

```
POST /v1/organizations/plugins/{plugin_id}
```